A small accounting software team hosts its invoice-matching agents with self-hosted Claude Managed Agents on Docker Compose. They have loaded a backup into a second database, with only the `postgres` container running, and they want the stack to use that data without editing connection settings.

One command, run in the old Compose directory, renames both databases:

```bash
docker compose exec -T postgres sh -c 'psql -U "$POSTGRES_USER" -d postgres \
    -c "ALTER DATABASE $POSTGRES_DB RENAME TO ${POSTGRES_DB}_upgraded" \
    -c "ALTER DATABASE ${POSTGRES_DB}_restored RENAME TO $POSTGRES_DB"'
```

Leave `$POSTGRES_USER` and `$POSTGRES_DB` as written, because the container sets them. `psql` connects to the `postgres` database and runs two statements. The first adds `_upgraded` to the current database's name, and that database stays on disk. The second gives the `_restored` database the original name, so existing connection settings now reach the backup's data.